The message below, returned by the Claude API as a 400 `invalid_request_error`, identifies a model whose thinking can't be turned off:

```text
"thinking.type.disabled" is not supported for this model. Use "thinking.type.adaptive" and to minimize thinking, set "output_config.effort" to "low".
```

Trying `"between_tools"` next won't help, because a model that always thinks gives the same message with that name in place of `disabled`. Either remove `thinking` from the request and lower effort, or pick a model that can turn off thinking.